On Vault Enterprise, the secrets mount and the login method can sit inside a namespace. A self-hosted Claude Managed Agents server learns it from `secret_store.namespace`, which is unset by default. The certificate authority behind Vault's certificate is supplied as a PEM file path in `secret_store.ca_cert_file`, also unset by default. A KV version 2 engine at `secret` needs no extra setting, and any other path goes in `secret_store.mount` (`CMA_SECRET_STORE__MOUNT`). Vault's `https://` URL is mandatory and belongs in `secret_store.address` (`CMA_SECRET_STORE__ADDRESS`). All four take effect only when `secret_store.type` is `hashicorp_vault`.